**Q: Need exactly one tool call per response on Claude Opus 5.6. Possible?**

Not through `tool_choice` alone. The "exactly one" guarantee comes from combining a forced type (`any` or `tool`) with `disable_parallel_tool_use`. Claude Opus 5.6 returns a 400 for both forced types, so that combination is gone there, and likewise on other models that reject forced tool use, such as Claude Fable 5.1.

The upper limit is still available in the Claude API:

```json
{"type": "auto", "disable_parallel_tool_use": true}
```

This `tool_choice` means at most one call, which includes zero. To cover the zero case, state in the prompt that the tool should be used, check each response for a tool call, and retry if none was made.